Output.ai is a plugin in the Claude marketplace, where its listing carries the label "Workflow development tools". The listing describes it as a workflow development toolkit for Claude Code. That toolkit has three parts: a set of specialist agents, a collection of slash-command skills, and a SessionStart hook that loads the conventions of the Output SDK.